**Q: I've done molecular cloning for years, and I assume an agent like Biomni has only been judged on computational work, never on experiment design. Am I right?**

No, Biomni's wet-lab design work has been evaluated too. According to Anthropic's case study on Biomni, the biomedical agent that Stanford researchers built on Claude, the cloning experiments it designed were validated in blind testing as equivalent to the work of an expert with 5+ years of experience. Protocol generation is one of the listed capabilities of Biomni's agent architecture, described as designing detailed experimental procedures that match expert standards. The equivalence finding concerns the design of cloning experiments specifically, and it appears among the key results that the case study reports for Biomni with Claude.